**When no template fits a team's process**

A team whose process isn't covered by any template can still have it set up in Fibery by explaining it to Claude in its own words. The same route works for familiar setups such as a content calendar, a company wiki, or sprints and bug tracking. Teams that prefer a head start can hand over a process doc or pick a ready-made recipe such as Shape Up. These options are offered by the Fibery plugin in the Claude marketplace.